Claude still answers questions about seed stock for an agricultural supplier, so the engineer who notices that an upgrade never completed is tempted to file a ticket for next week.

Waiting is risky. When the rollout of an MCP tunnel in Claude Enterprise stalls on Helm, things keep working only because the old pods are serving, and they serve only until they restart. A stalled rollout should be corrected immediately.

Diagnosis starts from the status of a new pod. `Init:Error`, `Init:CrashLoopBackOff`, `CreateContainerConfigError`, `Init:0/1`, `Pending`, `CrashLoopBackOff`, and `Running` without Ready each have a specific fix. For any other status, the engineer runs:

```bash
kubectl -n mcp-tunnel describe pod <pod>
```

The engineer corrects whatever the output names and then applies the change. An install with another install name swaps it in for `mcp-tunnel`; a research preview tunnel needs release 3.0.0 or later.